In Anthropic's litigation-legal plugin (claude-for-legal repository), the legal-hold skill's `--release` mode takes three inputs: confirmation of release authority (usually the signer or general counsel), a release date, and a retention instruction. That instruction might return material to normal retention, continue preservation for a defined period, or transfer it to archive. The mode drafts a formal one-paragraph notice as `legal-hold-release.docx`, adds a `history.md` entry and sets the date in `_log.yaml`:

```yaml
released: [YYYY-MM-DD]
```